**Administering Claude Models on Google Cloud (Anthropic managed): an overview**

Claude Models on Google Cloud (Anthropic managed) is the Claude API, operated by Anthropic and reached through a Google Cloud project. Setting it up creates a new Anthropic organization for that project, and several administration tools apply to that organization.

Workspaces can be managed in two places: the Claude Console and the Admin API. User profiles are available for attributing activity to your end customers. The Rate Limits API lets code read the limits in force, while spend limits at the organization level and the workspace level are handled in the Claude Console.

Reporting comes from two APIs with different coverage. The Usage and Cost Analytics API is available in beta. The older Usage and Cost API, marked legacy, is available only in part: its usage endpoint is supported and nothing else from it is.

Three rules shape how these administrative calls are made. The first concerns the address. The workspace, usage, cost, and rate limit endpoints use the base URL without the workspace, and so do the Activity Feed and the Safety Cases API (beta).

The second concerns permission. The offering has three predefined IAM roles, and `roles/claude.admin` is the only one of them that allows usage, cost, and Safety Cases API calls.

The third concerns credentials. API keys aren't supported on this offering, and that includes Admin API keys. The Admin API is therefore reachable for workspace management, but requests to it authenticate with Google Cloud credentials, just as other requests on this offering do.